A person whose address is one of a Claude Team plan organization's billing email addresses receives the invoices by email, because Anthropic sends all of them there automatically. To locate an invoice from an earlier payment, that recipient can run a mailbox search on the subject line, which reads "Your receipt from Anthropic".